**`/etc/claude-code/managed-settings.json` with a blocking hook**

`/etc/claude-code/managed-settings.json` is the Claude Code managed settings file that can carry a blocking hook on a Linux remote machine used by Claude Desktop SSH sessions. This version suits a machine that had no managed settings before, so it also sets `parentSettingsBehavior` to `"merge"`:

```json
{
  "parentSettingsBehavior": "merge",
  "hooks": {
    "PreToolUse": [
      {
        "matcher": "Bash",
        "hooks": [
          {
            "type": "command",
            "command": "/opt/claude-hooks/scripts/guard.sh"
          }
        ]
      }
    ]
  }
}
```

If the machine already has managed settings, merge only the `hooks` block into them.